**Before and after: everyday controls in Claude Code 2.1.332**

Several small behaviors of Claude Code differ once version 2.1.332 is installed.

**Dictating.** Tap-mode voice dictation used to turn the microphone off after 15 seconds or at a 2-minute limit. It now stays on until 60 seconds pass without new words or 10 minutes elapse. At that point the text remains unsent, and another tap adds to it.

**Scheduling.** The words "routine" and "cloud schedule" appeared in `/schedule`, in permission prompts and in the cloud offer from `/loop`. All three places now use "cloud scheduled task". Typing `/routines` continues to work.

**Looping in VS Code.** Restoring a conversation with `/rewind` in the side bar can stop a self-paced `/loop`, and the release added a warning for that case. VS Code also gained the installed version on the rows of Manage plugins, and a notification in more of the cases where closing a proposed diff leaves the edit unapplied.

**Switching models remotely.** A model switch made from claude.ai or the Claude mobile app now keeps the effort level saved for the previous model when the new model has no saved level.

**Answering prompts.** On destructive questions, such as `/clear` from an agent's view, PgUp and Home now land on No. A `/feedback` draft in the terminal starts on "Not now", which sits above separate rows for sending the report alone or with the transcript.